Limiting access by name works on some clouds, so a freelancer setting up a wedding-planning agent on Azure assumed she could restrict its server to secrets that start with `cma-server-prod--` inside the studio's general vault.

Azure doesn't scope roles that way: a role covers an entire key vault, not a prefix. A self-hosted Claude Managed Agents deployment that stores vault credentials in Azure Key Vault therefore gets a key vault of its own, one that uses Azure role-based access control. The steps are:

1. In the server archive, open `iam/azure-key-vault-role.json` and replace `SUBSCRIPTION_ID`.
2. Create a custom role from that file.
3. Assign the role, on the deployment's key vault, to the identity that the server runs as.

The `vault_url` in the server's `secret_store` settings names that key vault. Before relying on it, she runs `cma-server validate-store` against it.